**My editor's autocomplete offers one function for a Claude thinking budget and nothing similar for adaptive mode. Am I missing an import?**

No import is missing. The Anthropic Go SDK provides `anthropic.ThinkingConfigParamOfEnabled(N)` for budget-based thinking, and a counterpart named `ThinkingConfigParamOfAdaptive` doesn't exist. Adaptive thinking is written by hand as a struct literal: declare the adaptive parameter in a variable, then put its address in the union.

```go
adaptive := anthropic.ThinkingConfigAdaptiveParam{Display: anthropic.ThinkingConfigAdaptiveDisplaySummarized}
params := anthropic.MessageNewParams{
    Model:     "claude-sonnet-5-6",
    MaxTokens: 16000,
    Thinking:  anthropic.ThinkingConfigParamUnion{OfAdaptive: &adaptive},
    Messages: []anthropic.MessageParam{
        anthropic.NewUserMessage(anthropic.NewTextBlock("Is 221 prime?")),
    },
}
```

Don't fall back on the budget helper just because autocomplete shows it. It is meant for older models, and Fable / Mythos 5/5.1/5.2, Opus 4.7+ and Sonnet 5+ return a 400 when they receive it.